A veteran credit analyst sits down to write out her team's procedures for Claude and is unsure who her reader is. Should she write as if training a new hire, explaining everything from the basics?

Step 4 of the skill-creator skill, found in Anthropic's financial-services repository, settles the audience question. When editing a skill, whether newly generated or existing, the author should remember that it is being created for another instance of Claude to use. A skill is a package of knowledge, workflows, and tools that extends Claude, so it should include information that would be beneficial and non-obvious to Claude. The guide suggests asking what procedural knowledge, domain-specific details, or reusable assets would help another Claude instance execute the tasks more effectively. For the analyst, that points toward her team's particular procedures and away from general material.